**Questions and Answers for Teams Considering Paycor WISE Assistant for Claude**

**Who is the plugin for?**
Paycor WISE Assistant for Claude is aimed at HR administrators. Its marketplace listing says it offers them a faster and more intuitive way of working with information on HR, payroll, time, attendance, and reporting.

**What time saving is claimed?**
The listing says the plugin saves time by cutting down on context switching. Its reasoning is that workforce information and Paycor process guidance are accessible directly in Claude.

**What can a user do with workforce data?**
By the listing's account, a user can ask questions in plain language, retrieve authorized information, and summarize workforce trends or reporting insights.

**Does every user get the same results?**
Results depend on the user and the company. The listing states: "Responses and available actions reflect the user's Paycor account and role, permissions, company configuration, and enabled services." A team weighing the plugin can expect those factors to shape both the answers a person receives and the actions that person is offered.

**Which tools does it add to Claude?**
There are six: `ask_wise`, `create_wise_upload_ticket`, `get_wise_file_status`, `upload_wise_file`, `upload_wise_workbook`, and `get_wise_workbook_status`.